In its second step, the `breakdown-to-next-report` skill of Anthropic's Claude for Manufacturing plugin tells Claude to read four kinds of evidence together: the recent sensor window, the maintenance history with its free-text close-out notes, the technician's photographs, and the manufacturer's manual. It singles out the close-out notes as "the highest-signal input and the least used," because they hold what the technician actually wrote about what they found, in prose that nobody ever aggregates.